**Usage invoices and credit purchase receipts for the Claude API**

Usage invoices and credit purchase receipts are the two billing documents Anthropic issues for Claude API and Console usage. A usage invoice goes to an organization on a paid usage contract and covers its aggregated usage for a calendar month. A credit purchase receipt goes to an organization on prepaid billing and records a single purchase of usage credits. The organization's billing arrangement determines which of the two documents it receives.